**The JWT assertion token request in MCP's OAuth Client Credentials extension**

`POST /token` is the request that a Model Context Protocol (MCP) client sends to the authorization server to trade a JWT assertion, a token signed with the client's private key, for an access token under the OAuth Client Credentials extension. It carries four parameters:

```
grant_type=client_credentials
client_assertion_type=urn:ietf:params:oauth:client-assertion-type:jwt-bearer
client_assertion=<signed JWT>
resource=<MCP server URI>
```

The authorization server responds with an `access_token`, which the client uses as a Bearer token in its MCP requests.